As a control, the Inference hooks file check (beta, Claude Enterprise) has limited reach. It lets an organization's AI security server allow or deny some uploads on claude.ai, but it is not a hard boundary. Not every Claude product is covered, and neither is every route by which content gets to Claude. A member who sets out to get around the check is able to. Any type of upload that Anthropic doesn't list as covered might not be checked.